**Two algorithms advertised, one accepted**

Copying every signing algorithm from the discovery document into a validator's allow list is a mistake when building on signing in with Claude, which is in beta. The document advertises two, yet each app is set to only one, and that one is all it should accept except while a switch is under way. An app whose setting was never changed in the Claude Console gets ID tokens signed with ES256. An app that was switched there gets RS256.